**Restricting HTTP methods and paths after saving a Claude Tag connector**

An admin who has already saved a custom connector in Claude Tag can still limit which HTTP methods and paths its credential covers, provided that the credential has an allow rule. On the connector's page, find the credential's row, open its menu, and choose **Edit**. That opens the dialog where method and path are narrowed, which is titled **Edit connection**.